# Worked example: will Claude Desktop on 3P accept the Claude Code in a container image?

A corporate launcher, the organization's program for starting Claude Code, runs on a Linux SSH host and has to use a copy of Claude Code built into a container image. Claude Desktop on 3P passes one Claude Code version and accepts a window around it. The window reaches up to 30 patch releases after the passed version. Pre-release builds, and releases that need a newer Claude Desktop, are never accepted.

Suppose the image holds Claude Code 2.1.346.

**Device A runs Claude Desktop 20.3155.0.** Versions 20.3155.0 to 20.12914.0 pass 2.1.358 and also accept up to 13 patch releases earlier. The window is 2.1.345 (358 − 13) to 2.1.388 (358 + 30), so 2.1.346 is accepted. A later Claude Desktop version can go back to 10.

**Device B runs a version from 19.28495.1 and before 20.3155.0 that passes 2.1.355.** These versions accept up to 10 patch releases earlier, but none before 2.1.341. The window is 2.1.345 to 2.1.385, so 2.1.346 is accepted here too.

**Device C runs 20.3155.0 with `sshHostProgramsPreinstalled` set to `true`.** No window applies. Claude Desktop accepts only 2.1.358, the version that it passed, so 2.1.346 is not accepted.

Device C shows one of four cases in which only the passed version is accepted. The other three are:

- a launcher on the device itself rather than on an SSH host
- a device that gets its configuration from the Enterprise Admin Console
- a device running a Claude Desktop version before 18.35363.0